A DevOps contractor has confirmed that Claude Code streams at a client's office end during long thinking, and she needs the exact YAML for the fix. The client's Claude apps gateway has a `match: {}` policy that keeps its Claude Code settings under the `cli` key.

She sets `CLAUDE_STREAM_IDLE_TIMEOUT_MS`, Claude Code's stream idle timeout, through an `env` entry in that policy in `gateway.yaml`, writing the value as a quoted string:

```yaml
managed:
  policies:
    - match: {}
      cli:
        env:
          CLAUDE_STREAM_IDLE_TIMEOUT_MS: "1800000"
```

The value `1800000` is the starting point when the longest thinking pause is unknown. The gateway needs a restart to read the file, and developers then restart Claude Code. Had this been the gateway's first policy delivering settings, it would by default turn off most MDM and `managed-settings.json` settings.